Every time Inés changes her museum's question-answering bot, which pulls passages from collection records, she rereads dozens of replies by hand to see whether they got worse.

The Claude Cookbook guide "Retrieval augmented generation" (published July 2, 2024) shows a way to automate this. In its end-to-end evaluation, a judge model compares each Generated Answer, the system's output, with a Correct Answer, the reference. The recorded run used Claude 3.5 Sonnet as judge over 100 questions. Each verdict came back in this shape:

```xml
<content>
<explanation>The Generated Answer is correct. ...</explanation>
<is_correct>true</is_correct>
</content>
```

`<is_correct>` holds true or false, so Inés can count verdicts to get accuracy, and `<explanation>` tells her why an answer passed or failed. A full run can take a while and may hit rate limits, depending on her usage tier.